fal Agent lets users build creative workflows that automate multi-step creative tasks. According to fal's listing in the Claude Marketplace, these workflows rely on reusable skills and run "from initial concepts to finished assets." The listing names this capability "Build creative workflows." fal Agent is the creative agent, powered by Claude, that is built on fal's generative media platform.